Two colleagues at a fitness studio chain split up their Zoom work. One needs to schedule classes, hear about events and keep tokens fresh. The other wants a branded video layout on the studio's website for those same Zoom meetings. Both want to see where requests like theirs should land.

The `zoom-general` skill, part of the partner-built Zoom plugin for Claude in Anthropic's knowledge-work-plugins repository, gives two routing examples that fit:

- `Create a meeting, configure webhooks, and handle OAuth token refresh` routes to `zoom-rest-api -> zoom-oauth -> zoom-webhooks`.
- `Build a custom video UI for a Zoom meeting on web` routes to `zoom-meeting-sdk-web-component-view`.

The first is a chain, with the REST skill as primary and the auth and webhook skills attached after it. The second needs only one skill. The full TypeScript implementation and the handoff contract are in `references/routing-implementation.md`.